Console Admin API keys (`sk-ant-admin01-...`) created on the Admin keys page of the Claude Console are unable to hold the scope `read:compliance_org_data`. As a result, they cannot read organization metadata through the Claude Compliance API. Calls to the organizations, roles, groups, effective-settings or Security posture endpoints need a different credential: create a Compliance Access Key and select `read:compliance_org_data` when creating it.